`ReviewExpiryDays` in CloudFormation, or `review_expiry_days` in Terraform, is set when you deploy the setup file for an Amazon S3 Case bucket in Enterprise Frontier Safeguards (beta). It lengthens the default 2,555 days (about 7 years) for Safety Cases (Anthropic's investigation requests), Safety Notices (Anthropic's messages to you) and your responses. One of those files that expires, is replaced or is deleted remains as a noncurrent version for up to that number of days. Transcripts in `transcripts/flagged/`, the message copies, last up to 30 days, so copy them to other storage to keep them longer.